A 60-day notice window with a certified-mail requirement is really about 55 days, since the notice spends time in transit. Alerting on the date by which notice must be received therefore comes too late. Anthropic's renewal-tracker skill, in the claude-for-legal commercial-legal plugin, handles this by subtracting a transit buffer, `send_by_effective = cancel_by_effective - transit_buffer_days`, and its transit-time instruction has the red, orange and yellow urgency alerts run off that send date.